Dynamic workflow runs affect how far back self-hosted Claude Managed Agents can go without losing data. As soon as any agent has started one, releases 0.18.0 and earlier refuse the database, and the run's outcome makes no difference: a failed run counts too. From then on, returning to one of those releases takes a restore from backup. If no run has happened yet, setting `workflows.enabled` to `false` prevents the first one.